**Troubleshooting: markdown still shows after adding a MessageDisplay hook in Claude Code**

**Symptom.** A MessageDisplay command hook was registered to strip bold markers and backticks from Claude Code's responses, yet they still appear and the session shows no error.

**Explanation.** A failing MessageDisplay script is silent. Claude Code displays the original text and notes the failure only in debug output, so look there first.

**On macOS or Linux,** check these:

- The handler is `{"type": "command", "command": "${CLAUDE_PROJECT_DIR}/.claude/hooks/plain-display.sh", "args": []}`, listed in a `hooks` array under `MessageDisplay` in settings.
- The script was made executable with `chmod +x`.
- `jq` is installed, since a missing `jq` makes the script fail.
- The command after `#!/bin/bash` matches this:

```bash
jq '{hookSpecificOutput: {hookEventName: "MessageDisplay", displayContent: (.delta | gsub("\\*\\*"; "") | gsub("`"; ""))}}'
```

Batches without markdown look the same before and after, so test on a response that has some.

**On Windows,** the handler uses `"command": "powershell.exe"` with `"args": ["-NoProfile", "-ExecutionPolicy", "Bypass", "-File", "${CLAUDE_PROJECT_DIR}/.claude/hooks/plain-display.ps1"]`. The execution policy flag permits the local script, but Group Policy can still block it. `-NoProfile` avoids loading the PowerShell profile, which keeps startup quick. The script body should be:

```powershell
[Console]::InputEncoding = [Console]::OutputEncoding = [Text.UTF8Encoding]::new($false)
$batch = [Console]::In.ReadToEnd() | ConvertFrom-Json
$text = $batch.delta -replace '\*\*', '' -replace '`', ''
@{
  hookSpecificOutput = @{
    hookEventName = "MessageDisplay"
    displayContent = $text
  }
} | ConvertTo-Json
```

**Related symptom.** If non-ASCII characters come out damaged on Windows, confirm that the first line is present. It makes the script read and write UTF-8.